**Asking about work that is still in progress**

A side question posed in the middle of a turn used to miss that turn, because its view was limited to the last one completed. Release 0.3.280 of the Claude Agent SDK for TypeScript extended the view to the active turn's prompt, its replies and those tool results that have already finished. The method with this behavior is `askSideQuestion()`.